**Q: I have my label GUIDs. Where do they go so Claude Desktop blocks that content?**

They go in the local Microsoft 365 connector's entry. In the in-app configuration window or the Enterprise Admin Console, go to **Connectors** and open your Microsoft 365 server. Under **Sensitivity labels**, click **Add** for each label, paste the GUID into **Label GUID**, and make sure **Effect** is `block`.

If you write the JSON, plist, or registry value yourself, add `sensitivityLabels` inside the Microsoft 365 entry in `managedMcpServers`:

```json
{
  "name": "Microsoft 365",
  "server": "microsoft365",
  "tenantId": "DIRECTORY_TENANT_ID",
  "clientId": "APPLICATION_CLIENT_ID",
  "sensitivityLabels": [
    { "labelId": "LABEL_GUID_1", "effect": "block" }
  ]
}
```

With a list, `tenantId` must be your tenant's GUID.